**Telling a finished turn from one that is waiting on you**

A command-line tool for tidying photo libraries exits before its agent has finished. The developer's Go loop quits whenever the session goes quiet, even when the agent has only paused to ask permission for a tool call.

A Claude Managed Agents session (beta in the Go SDK) signals idleness with `anthropic.BetaManagedAgentsSessionStatusIdleEvent`, and the stop reason decides what to do:

```go
tail:
for stream.Next() {
    switch event := stream.Current().AsAny().(type) {
    case anthropic.BetaManagedAgentsSessionStatusIdleEvent:
        if event.StopReason.Type != "requires_action" {
            break tail
        }
    }
}
```

Here `stream` comes from `client.Beta.Sessions.Events.StreamEvents`. A stop reason of `"requires_action"` means the session is waiting on the client, so the loop keeps streaming. Each paused call is answered at its own event, for example by sending a tool confirmation when an event's `EvaluatedPermission` is `ask`. Any other stop reason on an idle event ends the loop.